"15+ Atlassian products" is the figure that one Claude marketplace listing gives for what its plugin links to Claude Code. The items it names individually are Trello, Loom, Goals, Jira Service Management, Bitbucket pull requests, Confluence pages and Jira issues. The plugin that makes this claim is Atlassian Teamwork Graph CLI, which Atlassian built for coding agents in the terminal or on the desktop.